To write Claude Code managed settings for an RBAC Group, a Claude Enterprise administrator first looks the group up in the RBAC Groups API and takes its ID, a string starting with `rbac_group_`. Two separate keys are not needed for the lookup and the write, because the `read:rbac_groups` and `write:claude_code_managed_settings` scopes can sit on a single key. The ID then goes into the URL of the Set RBAC Group Claude Code Managed Settings endpoint, which is in beta, as the path parameter `rbac_group_id`.